Every Monday, a project lead opens his email assistant and finds the task list from Friday gone, because the developer kept it in the browser's memory. He has resorted to pasting the tasks into a note before closing the tab. The assistant is built on the email agent demo in the anthropics/claude-agent-sdk-demos repository.

The demo's UI State and Components Specification addresses this with UI state, structured data that is stored in the database and survives across sessions. Each state instance has a unique state ID, and actions and listeners read and write it through `uiState` on their TypeScript context:

```typescript
async function loadBoard(context: ActionContext) {
  return await context.uiState.get<{ tasks: string[] }>("task_board");
}
```

`get` returns `Promise<T | null>`, so the code should handle a `null` result. Data saved on Friday with `uiState.set` is still in the database for Monday's session.